An internal dashboard at a logistics company needs a button labeled "Investigate". Priya, who builds the dashboard, already has a saved Claude Code setup that does the investigation, but so far nothing outside claude.ai can start it at the moment someone clicks.

Her saved setup is a Claude Code routine: a prompt, repositories, and connectors stored in Claude Code on the web. The routine fire endpoint is its HTTP entry point:

```http
POST https://api.anthropic.com/v1/claude_code/routines/{routine_id}/fire
```

A POST to this URL starts a new run of a routine that already exists and returns the ID and URL of the resulting session, which the dashboard can display as a link. Priya should plan for change, because this API is experimental. Its request and response shapes, rate limits, and token semantics might change.